**Timeline: a foreign trademark enters the ip-legal portfolio register**

This sequence follows a trademark from a jurisdiction whose maintenance rules are not built into the portfolio skill, part of the ip-legal plugin in Anthropic's claude-for-legal repository.

**Intake.** The user runs `/ip-legal:portfolio --add`. Two of the questions concern ownership. One asks for the record owner, which the skill collects because it matters for §8 filings (US declarations of use) and assignments. The other asks for the business owner, the product line or brand manager the asset matters to.

**Rules capture.** Lacking built-in rules, Claude is directed to open the `custom_rules` flow with this line:

> I don't have maintenance rules for [Jurisdiction] / [Asset type] built in. Let me capture them so we can track this going forward.

Four questions follow. They cover the maintenance events that apply, such as renewal every N years, annual annuities or declarations of use; the trigger for the due date, such as filing, registration or grant date, national phase entry or another anniversary; any grace period and its cost; and whether a foreign associate or local agent manages the asset.

**Writing to the register.** The answers are stored under `custom_rules:`. The add mode also has Claude compute the asset's next deadlines and append it to `assets:` in `portfolio.yaml`.

**First report.** If the mark is agent-managed, `/ip-legal:portfolio --report` lists it with an instruction to confirm directly with the local agent, or to add one with `--update` when none is recorded. If a needed field is missing, it is listed as unknown, with that field named and a direction to confirm with the IP management system, USPTO TSDR or the relevant registry before relying on the report.

**Later assets.** The stored rules apply to future assets in the same jurisdiction.